# Troubleshooting: members have Chat and Cowork unified when they shouldn't

**Symptom:** In a Claude Enterprise organization, people outside the intended group see the new unified Claude experience, where chat and Cowork share one conversation. Its admin setting is Chat and Cowork unified.

**Cause 1: they hold a built-in role.** The organization setting must be on before any role can grant the experience, and once it is on, every User, Admin, Owner and Primary Owner has access. Built-in roles can't be cleared from the role list. Put these people on a custom role that has Chat and Cowork unified turned off. The right time for that move is before the organization setting goes on.

**Cause 2: their role is on "All capabilities" or "All generally available".** Such roles can't be cleared either, so their users are included unless moved first. New roles begin on All capabilities, which contains Chat and Cowork unified.

**Cause 3: their role was left selected.** Turning on the organization setting opens a list in which every eligible role starts selected, even one where the capability was off. An exclusion role has to be cleared in that list, and a pilot calls for clearing every other role that allows it.

**Cause 4: the December 8, 2026 change.** The setting turns on by default on November 16, 2026 if no admin has turned it on or off. For an organization still in that default state on December 8, custom roles with both Chat and code execution selected receive the experience, overriding an admin's earlier choice to turn it off for the role. Turn it off again by role after that date. Organizations where an admin has turned the organization setting on or off are exempt from this change.